**Q: I'm new to managing Claude Desktop. Can we show our company logo in the app somewhere, and what kind of image does it want?**

Yes, if you run a third-party (3P) deployment, meaning Claude Desktop uses your organization's own model provider. Version v5.11492.0, from 2026-11-12, added a setting called `deploymentLogo`. It displays your organization's logo beside the organization announcement.

The value is the image itself: take a PNG image, encode it as base64, and paste it in as a `data:` URI. Mind the order of the rollout. Update all of your devices first, and only then put `deploymentLogo` in a device profile.